When one decision turns up in chat, in email and in a document, a search answer does not need to report it three times. The duplicates can become one narrative item built on the most complete version, supplemented with whatever details only one source holds, and credited to all the places where the information appeared. Anthropic's enterprise-search plugin gives Claude this merging procedure in its knowledge-synthesis skill.